An airline-style seat and baggage assistant for a coach company passed its pre-launch tests, and the team moved on. Weeks later, a developer notices one account sending dozens of reworded messages a day, each trying to get Claude to write something unrelated to travel. Nobody has been looking at whether any attempt succeeded.

The assistant is supposed to be a non-promptable offering on Claude Platform, which means that the product enforces limits on what end customers send, what they see, or both. Keeping those limits working includes monitoring them.

Monitoring has two parts. Watch for replies that go past the limit, which here means reviewing whether Claude's answers left the subject of seats and baggage. Then throttle or block people who repeatedly try to get around it, such as this account. Any gap that monitoring exposes needs a prompt fix, or the offering is treated as promptable.